Checking citations against current databases, rather than depending on training knowledge, is what the Claude for Legal README says a research connector enables Claude to do, along with drawing on authoritative sources. For that reason the README puts connecting a research tool first among setup steps. A one-time authorization is all the user performs, since each plugin arrives preconfigured with connectors that vary by practice area, among them Solve Intelligence, Descrybe, Trellis and CourtListener.